**Q: I'm new to workforce data. Isn't a job title the same level of seniority wherever it appears? I'd have guessed a lookup table was all Aura Intelligence needed.**

A lookup table was roughly what Aura Intelligence started with, and it fell short. Before adopting AI, the workforce analytics company categorized roles with basic manual lookups and fuzzy matching, a technique that matches text by approximate similarity. Anthropic's case study on Aura says this manual approach couldn't capture industry context. Its example is the title Vice President: at a bank it typically marks a mid-level position, while in tech the same title indicates senior leadership. With 200 million titles and industry pairings to analyze, plus data in multiple languages, Aura turned to Claude in Amazon Bedrock.